**Receiving Zoom RTMS video above 5 fps**

Frame rates higher than 5 fps need the H.264 codec in Zoom RTMS, so HD video at 25 fps is requested with `video: { codec: 7, resolution: 2, fps: 25 }`, where 7 stands for H.264 and 2 for HD. A codec that does not suit the frame rate is one reason video never arrives. The others are a `media_type` bitmask lacking VIDEO (2), video not being enabled, and individual video mode with no participant subscription. The partner-built Zoom Plugin for Claude covers all four under No Video Data.